Multiple URLs can be listed in one DMCA takedown notice, provided they all come from the same service. Besides those specific permalinks, a sender is asked to name the platform or service provider, to describe how the material infringes (verbatim copy, substantially similar or derivative), and to supply screenshots or evidence in which the timestamp and URL can be seen. Gathering these four items is the job of Step 2 of send mode in `/ip-legal:takedown`, part of the ip-legal plugin in Anthropic's claude-for-legal repository.